The Claude Files API, which holds uploaded files for use in Messages API requests, has two size limits. A single file can be at most 500 MB. All stored files together can occupy up to 1 TB, and that total is counted per organization. The first number restricts each individual upload, while the second restricts the organization's storage as a whole.